**Q: My search tool occasionally produces a huge response. What should it do once it goes over the size limit?**

It should cut the item list and tell the caller. The mcp-builder skill's Node/TypeScript guide in anthropics/skills (for projects already on v1 of `@modelcontextprotocol/sdk`) checks the result against `CHARACTER_LIMIT`, a 25000-character maximum, and keeps about half the items, with a minimum of one:

```typescript
if (result.length > CHARACTER_LIMIT) {
  const truncatedData = data.slice(0, Math.max(1, data.length / 2));
  response.data = truncatedData;
  response.truncated = true;
  response.truncation_message =
    `Response truncated from ${data.length} to ${truncatedData.length} items. ` +
    `Use 'offset' parameter or add filters to see more results.`;
  result = JSON.stringify(response, null, 2);
}
```

The `truncated` flag marks the cut. `truncation_message` gives the item counts before and after, and advises using `offset` or adding filters to see more.